When should a Zoom Contact Center web integration clean up, and how should it organize session data until then? The Zoom plugin for Claude answers that the `end` status marks the boundary for cleanup and that `engagementId` is the key for every piece of session data. It also asks for event handlers that are re-entrant and idempotent, so that overlapping or repeated runs are safe. These three points form the State Strategy part of the plugin's "Web Lifecycle and Event Model" reference.